**A shell shortcut that never opens the pull request**

Marcus likes one-liners, so he wrote a small shell shortcut that passes the pull request command to `claude -p`. Each run ends with `Nothing started. Claude Code's built-in /ship doesn't start in this kind of session`.

Claude Code's `/ship`, which opens a pull request or merge request, doesn't start in sessions such as `claude -p`. `/steward`, which starts Claude's ongoing work on a pull request that's already open, prints the matching message in the same circumstances. Marcus has to drop the shortcut and start Claude Code in a terminal:

```bash
claude
```

At the Claude Code prompt, he types the command:

```text
/ship
```

He would type `/steward` there in the same way for a pull request that he had already opened.